**Q: I'm a solo practitioner with nobody above me. I worry the product-legal setup interview will keep asking who approves my work. How does it handle that?**

It reframes those questions. For a solo or small-firm user with no hierarchy, the `cold-start-interview` skill in Anthropic's product-legal plugin (anthropics/claude-for-legal) tells Claude to skip the escalation-chain questions. Instead of "who approves above your threshold," Claude is told to ask "when do you call in outside counsel or a colleague for a second opinion." In your practice profile, the escalation matrix maps to *consult* rather than *route for approval*. The question about what the general counsel (GC) asks in every review also changes, becoming "what do you always double-check before shipping."